**Git Credential Manager, the macOS Keychain helper and `git-credential-store` with Claude Code auto-update**

Git Credential Manager, the macOS Keychain helper and `git-credential-store` are git credential helpers that can authenticate Claude Code's background auto-update check for a private plugin marketplace on an HTTPS remote. Each one works once it holds a credential for the host. The check looks for new commits unattended and never prompts, so a helper qualifies when it can supply a stored credential without asking the user anything.